**Porting note: moving an async-tools client to Java, PHP, C# or Go**

Three field names change spelling when a Claude Managed Agents client (beta, header `managed-agents-2026-04-01`) that handles async tools moves to one of these SDKs. The logic around each field carries over unchanged.

| Field | Java | PHP | C# and Go |
|---|---|---|---|
| `is_error` | `isError` | `isError` | `IsError` |
| `evaluated_permission` | `evaluatedPermission` | `evaluatedPermission` | `EvaluatedPermission` |
| `session_thread_id` | `sessionThreadId` | `sessionThreadID` | `SessionThreadID` |

Java and PHP agree on the first two rows and differ in the last by one letter's case.

**`is_error` belongs to the cancel path.** At a timeout or a user's request, your code stops its own work on the custom tool call and then sends `user.custom_tool_result` with this field `true`. Write in the text that you stopped the call and whether you know how it turned out. Port the exception as well: if the call is still waiting for your confirmation, deny it and send no result.

**`evaluated_permission` belongs to the reconnect path.** The list of pending calls starts from custom tool calls plus any call where this field equals `ask`. Store each call once, since a subagent's call shows up on the primary thread as well. A result on the thread that made the call removes it. For built-in and MCP calls, a confirmation on that thread also removes it.

**`session_thread_id` ties a status event to its thread.** On reconnect, find each idle thread's latest `session.thread_status_idle` event with it. If that event has `retries_exhausted`, discard the thread's calls, because the server closes them the next time the thread runs. Calls from a `terminated` thread are discarded too, as no more input can reach that thread.